Sales engineers carry a product-demo chatbot to trade shows and run it under whichever account is configured that day. The developer wants small follow-up requests, yet an error screen in front of a prospect is unacceptable.

Message threads, the Messages API beta that keeps a conversation server-side, shrink those requests, but the API can refuse them, for example for an organization with HIPAA readiness enabled. By default, the resulting `thread_unsupported_request` error reaches application code. Creating the SDK thread helper with `"continue_unthreaded"` makes it send that turn and all later ones without `thread`. In Python (`anthropic` 2.2.0 or later):

```python
thread = client.beta.messages.thread(
    model="claude-opus-5-6",
    max_tokens=16000,
    system="You demo our product to visitors.",
    unsupported_request_behavior="continue_unthreaded",
)
```

Here `client` is `anthropic.Anthropic()`. TypeScript (`@anthropic-ai/sdk` 1.2.0 or later) spells the option `unsupportedRequestBehavior: "continue_unthreaded"`.